An IT administrator, Deborah, wants her directory tool to hand back a plain list of staff accounts. She had assumed she would need to wrap the list inside an object with a made-up key.

Under the Model Context Protocol (MCP) specification 2026-07-28, a tool's `outputSchema` (the JSON Schema for its structured result) can itself be an array schema. A `list_users` tool declares:

```json
"outputSchema": {
  "type": "array",
  "items": {
    "type": "object",
    "properties": {
      "id": { "type": "string" },
      "name": { "type": "string" },
      "email": { "type": "string" }
    },
    "required": ["id", "name", "email"]
  }
}
```

The result's `structuredContent` is then a JSON array:

```json
[
  { "id": "1", "name": "Alice", "email": "alice@example.com" },
  { "id": "2", "name": "Bob", "email": "bob@example.com" }
]
```

Each element must include `id`, `name` and `email`, because the `items` schema requires all three.